**Moving from a skip list to a pilot list, and back**

An online travel agency currently inspects everyone's Claude prompts except two teams. Its administrator now wants the reverse, a short list of teams that are inspected, and hopes to keep the old skip list in place for later.

Inference hooks, which send a Claude Enterprise organization's prompts to an AI security server for allow or deny verdicts, don't combine the two. An organization uses either role exclusions or selected roles. Every excluded role has to be removed before **Inspect** is switched to **Only selected roles**. After the switch, roles are added or removed in the selector under **Inspect**.

To return to inspecting everyone, turn **Limit by role** off. Once the administrator confirms, that action removes every excluded role and turns **Only selected roles** off, so the earlier exclusions would need to be selected again.